Getting Enterprise Frontier Safeguards (EFS), a Claude Platform beta, lets workspaces that are configured to retain data keep copies of API requests and responses. The copies may sit in Anthropic-managed storage or in your own bucket. Later reconfiguration of workspace or organization settings leaves copies that were already kept where they are. Reading is restricted too: your team can read a copy only if you connect **Safety Case and Transcript storage** or if Anthropic flags that copy for your review.